To launch the command-line MCP chatbot (`cli_project.zip`) of Claude Academy's "Claude with Google Cloud's Vertex AI" course, finish the setup and navigate to the project directory in the terminal. The command depends on the tooling. Standard Python users run:

```bash
python main.py
```

With UV, the recommended choice, the command is:

```bash
uv run main.py
```

Either form executes the same script, `main.py`.